**I'm new to on-call work and was reading the made-up webhook incident, INC-2044, in Anthropic's oncall-kit test fixtures. I took the moral to be that they watched the wrong signal when they closed it. Is that right?**

Yes. In that fictional thread, the incident was cleared on merge health, while the actual symptom was webhook delivery. Merges served as a proxy, meaning an indirect signal standing in for the thing that was broken. Mel Ortiz records the lesson as "a healthy proxy proves only the path it measures".

Kai Chen spells out the reason: "merges flowing" never proved delivery was healthy, because the two run on different paths. When the problem came back, Mel noted that merges had been fine the whole time and "were never the thing to watch", since the provider's delivery pipe had degraded separately.